# Case study: one trip-planning turn across three Claude API requests

A travel assistant on the Claude Messages API offers two tools: Anthropic's web search tool, which the API runs, and a booking lookup, a client tool that the application runs. A user asks which events fall during their booked stay.

**Request 1.** Claude calls both tools in one group of parallel tool calls. The response ends with `stop_reason: "tool_use"`, and the search has not run. This is the expected behavior when web search and a client tool share a parallel group. The application runs the booking lookup and returns its result.

**Request 2.** The API now runs the deferred search. The turn goes on for a long time, and the API pauses it with `stop_reason: "pause_turn"`. The application puts the paused assistant message, unedited, into a new request. Had the request enabled Resumable Messages (beta), the continuation would use the response's resumption token, since a continuation that enables the feature without a token can return a 400 error.

**Request 3.** The turn finishes with `stop_reason: "end_turn"`. One `web_search_tool_result` block holds an error object with the code `query_too_long`, meaning the query exceeded the maximum length.

The application files that code with the two others that concern the search request itself:

- `invalid_tool_input` reports an invalid search query parameter.
- `request_too_large` reports an oversized search request, for which a long domain filter list is the typical cause.

It tracks `unavailable`, the code for an internal error, separately.